**Q: If I add a redirect URI to our live Claude Linked billing app, do requests billed to existing customers start failing while Anthropic reviews it?**

They keep working. Until Anthropic approves a change to a live Linked billing app (a Claude Platform OAuth beta feature), customers who had already linked their organizations stay linked, and you can continue billing requests to them. Two limits do apply in that window. A customer who unlinks can link again only through a person on the app's **Test users** list. And a change to a customer's spend cap follows the cap rules used while testing. With invoiced billing, no change starts a review in the first place.